**Fetching a compliance review item in Go**

An item ID is required to read a compliance review item with anthropic-sdk-go, since the Items service supports lookup by ID and nothing else. The lookup is a GET on /v1/compliance/review/items/{item_id}, and its result is a pointer to `anthropic.BetaComplianceReviewItem`. In the Anthropic Go SDK's beta namespace, this call is named `client.Beta.Compliance.Review.Items.Get`.

```go
client.Beta.Compliance.Review.Items.Get(ctx context.Context, itemID string, query anthropic.BetaComplianceReviewItemGetParams) (*anthropic.BetaComplianceReviewItem, error)
```